To send a user to Zoom for consent with PKCE (Proof Key for Code Exchange), an app puts the challenge in the URL and holds on to the verifier, storing it in the session for the callback. Alongside `code_challenge`, the URL states `code_challenge_method=S256` and includes `response_type=code`, `client_id` and `redirect_uri`. All five parameters are appended to `https://zoom.us/oauth/authorize` in the Node.js example given by the zoom-oauth skill of the partner-built Zoom plugin for Claude.